The founder of a tabletop-miniatures marketplace inherited a cloud setup from a freelancer who no longer answers messages. In the Verification Portal she clicked **Refresh** on the linked cloud account, expecting its Claude Platform organization to link. It didn't, and the portal reported that the organization “is already managed under another Verification Portal profile”. She has no admin sign-in for that organization and knows nobody who does.

This message has two remedies: sign in as an admin of that Claude Platform organization, or contact Anthropic support. With the first out of reach, the second is hers to use. Support is available through https://support.claude.com/en/articles/9015913-how-to-get-support.

Her request should give her organization's name, the cloud account's ID, and the message in full: “The Claude Platform organization on this account is already managed under another Verification Portal profile”.